**I've maintained a few skills for a while now. Is there a defined loop for improving one, or is it ad hoc?**

There is a defined one. The skill-creator skill in Anthropic's anthropics/financial-services repository sets out a four-step iteration workflow as part of Step 6 of skill creation:

1. Use the skill on real tasks.
2. Notice struggles or inefficiencies.
3. Identify how SKILL.md or the bundled resources should be updated.
4. Implement the changes and test again.

Here SKILL.md is the skill's required file of frontmatter and instructions, and bundled resources are its optional scripts, references and assets. The workflow begins with real use, and it finishes with another round of testing after the changes are in.